Finding missing submissions, summarizing reporting status, and building portfolio tables are tasks that one Claude marketplace plugin says it handles from within Claude. Its listing also names generating refreshable Excel formulas, validating LX expressions, inspecting source context or traceback links, and discovering entities, fields, dimensions, and metrics. That plugin is Lumonic, which connects Claude to permission-aware portfolio monitoring and reporting data.